**`404`, `409`, and `413` at a glance (Plugins API)**

| Status | Meaning in the Claude Enterprise Plugins API |
| --- | --- |
| `404` | The resource was not found, or the API is not enabled for the organization, in which case the endpoints read as nonexistent. |
| `409` | A name is taken, a version's `content_scan` reads `processing`, or a conflicting upload is in progress. |
| `413` | The request body is over the size limit, which is 200 MB for an upload and 32 MB for marketplace validation. |